`/income-statement`, `/variance-analysis` and `/sox-testing` are three of the slash commands in Anthropic's Finance & Accounting plugin. `/income-statement` produces a profit and loss statement (P&L) with period-over-period comparison and variance analysis. `/variance-analysis` decomposes variances into drivers, with narrative explanations and waterfall analysis. `/sox-testing` supports SOX (Sarbanes-Oxley) compliance testing by generating sample selections, testing workpapers and control assessments.